**Reading a rule, editing it, and saving it back**

A developer at a furniture retailer is building an internal admin page for the rules that govern which hosts Claude can reach. The plan is to fetch a rule as JSON, let an admin edit it, and post the whole object back.

These rules are domain entries in a Claude Tag Bundle, and the Claude Tag API (beta, limited to Claude Enterprise organizations) expects a trimmed body for updates. A response includes `type`, `id`, `bundle_id`, `read_only`, `created_at`, and `updated_at`, but an update should carry only `match` and `action`. Inside `match`, he must also drop `condition`, an extra Common Expression Language (CEL) condition that the API can't set. In plain Python, with the fetched JSON parsed into a dictionary named `entry`:

```python
match = {k: v for k, v in entry["match"].items() if k != "condition"}
body = {"match": match, "action": entry["action"]}
```

He sends `body` to `POST /domains/{domain_id}` under the Bundle's URL.